**Can we run Enterprise Frontier Safeguards on Anthropic's storage alone?**

*We'd rather not maintain a bucket for this.*

No. Enterprise Frontier Safeguards (EFS), in beta on Claude Platform, requires a bucket of your own, hosted on either Amazon S3 or Google Cloud Storage. The encryption key is the optional piece.

An Organization Admin adds the bucket on the Data retention page of the Claude Console, with **Organization** selected at the top, following the customer-owned storage steps for the chosen cloud provider. Workspaces can use the bucket only once **Test setup** passes. Pick it deliberately, because a bucket that a workspace uses becomes tied to the organization, and that tie should be treated as permanent.